**One package for commands, agents, skills, and connectors**

Commands that you run by name and agents that Claude hands parts of a task to can be installed together in the same package. That package can also carry skills, meaning written instructions for doing a task your way, and MCP connectors, which give Claude access to a tool or data source. An installable package of this kind is what Claude calls a plugin.